When the automated helper couldn't resolve a seat problem, Yusuf, an office manager, wasn't sure who at his firm could reach a person at Anthropic. The IT lead wants to record the answer in the internal runbook.

The Claude Compliance API covers this with two booleans returned by `GET /v1/compliance/organizations/{organization_id}/settings`. `support_contacts_enabled` reports whether designated members can contact Anthropic's support team when the AI support agent cannot help. Administrators know it as "Message the Anthropic team". `support_contact_always_include_admins_owners` reports whether admins and owners are automatically included among the members who can make that contact, and its admin name is "Always include admins and owners".

If both are true, the runbook can send Yusuf to any admin or owner. If the second is false, it should not assume that those roles are included automatically.